A junior equity researcher is tired of tools that forget last week's work and start from zero on every company. She wants to know where an AI team could keep its notes. In the Research Desk workshop app, from Anthropic's anthropics/cwc-workshops repository, they go into a Claude Managed Agents memory store that is shared by every session and persistent across runs.

The store has two areas:

```
/companies/<TICKER>/…
/memos/…
```

The first holds notes per company, and the second holds memos. Each filing analyst writes what it learned into the store. When she asks a question, the head of research, the agent she chats with, reads this desk memory and dispatches analysts where it needs fresh work. The web console includes a memory browser.